Nomura Research Institute (NRI) is a Japanese consulting and IT solutions firm that appears in one of Anthropic's customer case studies. According to that case study, NRI uses Claude in Amazon Bedrock to automate the analysis of complex Japanese documents. The clients served by this work come from the financial, manufacturing and distribution sectors, and the case study lists AWS as the partner and Asia Pacific as the location.